Connections to a solar installer's quoting server were closed a minute ago, and the administrator believes the stolen credentials died with them. They are still unrevoked, because archiving a Claude Enterprise MCP tunnel doesn't revoke its tokens.

An Owner or Primary Owner handles this after archiving:

1. On the **Tunnels** page in **Organization settings**, set **Status** to **All**.
2. Open the archived tunnel.
3. Revoke each token under **Setup tokens**.
4. Revoke each token under **Connect tokens**.

Both lists need attention, and every token in them is revoked. If a revoke fails, the Owner tells the engineer who runs the tunnel stack, and the failure is also reported to the Anthropic account team. A tunnel whose banner said "This is a beta tunnel" skips this step entirely.